**Q: Checking my reading of `max_items` on `anthropic_beta_tunnels`: setting it to 0 means no limit, the same as leaving it out, correct?**

Correct. For the `anthropic_beta_tunnels` data source in the Anthropic Terraform provider (`anthropics/anthropic`, in public beta), `max_items` is an optional Number giving the maximum number of items to fetch. When it is unset, all items are fetched, and a value of 0 has the same effect: it fetches everything rather than nothing.

To cap the listing, give it a positive number. This configuration fetches at most five tunnels into the read-only `items` list:

```hcl
data "anthropic_beta_tunnels" "capped" {
  max_items = 5
}
```